**`system.message`: typical uses**

`system.message` suits the moments when an agent's system-level guidance has to be updated while its Claude Managed Agents (beta) session is already under way. Three examples:

- The agent should adopt a different persona.
- Its constraints have been revised.
- Your application fetched context at runtime, such as the user's current timezone.

The event is available only when the agent's model supports mid-conversation system messages, so confirm that support before you build on it.